**I figured I could swap the model or rewrite the system prompt on a Managed Agents session partway through. Isn't that what the `agent` field on the update call is for?**

It's narrower than that. In the Claude API's beta Update Session endpoint (`POST /v1/sessions/{session_id}`), the `agent` parameter does update the agent configuration, but just two things inside it can change mid-session: `tools` and `mcp_servers`. The model and the system prompt aren't among them.

Two further conditions apply. First, the session has to have been created from an agent reference or a deployment reference; otherwise `agent` isn't valid. Second, the session must not be running when you send the update, so wait until it has stopped running before changing its tools or MCP servers.